A documentation generator runs in the build pipelines of Acme's repositories and calls the Claude API. Access should go to any company repository, but only from the main or release branch. Requiring a single exact branch value cannot express "one of these two".

Workload Identity Federation (WIF), which exchanges a JWT for an Anthropic access token, offers the `condition` matcher in a federation rule's `match` block. It holds a Common Expression Language (CEL) expression that must evaluate to `true`:

```text
claims.sub.startsWith("repo:acme-corp/") && claims.ref in ["refs/heads/main", "refs/heads/release"]
```

The expression has a single variable, `claims`, a map holding the full decoded JWT claim set. Nested objects are accessible as nested maps. Here the first half checks how `sub` begins, and the second checks that `ref` is one of the two branches. A CEL condition is a security boundary, so it should be `true` only for intended tokens.